# Decision Guide: Where to Put `icons` and `websiteUrl` in MCP

SEP-973, a Final proposal for the Model Context Protocol (MCP) created on 2025-07-15, answered a display problem. Implementations exposed namespaced metadata only, which left clients showing generic labels without visual cues. The guidance below reflects the design as accepted, and the current MCP specification governs anything changed since.

**Do you want users to recognize your server or client as a whole?** Set `icons` on the `Implementation` object, the schema that describes an MCP implementation. Clients can then identify a third-party implementation visually.

**Do you want users to reach your documentation?** Set `websiteUrl`, also on `Implementation`. A client can link directly to it, which sends users to more information with one click.

**Do you want a particular tool, resource or prompt to stand out?** The `Tool`, `Resource` and `Prompt` interfaces each gain this optional field:

```typescript
icons?: Icon[];
```

In a slash command interface, for example, an icon makes it immediately clear which tool or resource source is in use.

**Do you want a separate website link for each tool?** SEP-973 does not provide one. It adds `websiteUrl` to `Implementation` alone.

| Object | `icons` | `websiteUrl` |
| - | - | - |
| `Implementation` | Optional | Optional |
| `Tool` | Optional | Not added |
| `Resource` | Optional | Not added |
| `Prompt` | Optional | Not added |

**Are you building a client instead of a server?** The fields are open to you too. Both sides of the protocol can use them for all implementations, although the proposal anticipated that early use would center on server-provided implementations.